**My MCP app widget renders as a blank rectangle and the main console shows nothing. I'm using the build-mcp-app skill from mcp-server-dev. Which of its docs should I read?**

Read `references/iframe-sandbox.md`. That file covers the Content Security Policy (CSP) and sandbox constraints that apply to widgets, along with the bundle-inlining pattern, image handling and host theming. The `build-mcp-app` skill calls CSP violations the number one reason widgets fail silently, with exactly the symptom you describe: a blank rectangle and no error in the main console. It advises opening the iframe's own devtools console and points to `iframe-sandbox.md` for the details. External origins are blocked by default unless the resource declares them under `_meta.ui.csp`.